**Troubleshooting: Claude's answer is cut off, or text goes missing after continuing**

*Symptom 1: the answer ends early and `stop_reason` is `max_tokens`.*

The Messages API response hit the output limit set by the `max_tokens` parameter. Raise the limit, or collect the text so far and ask for the remainder. The follow-up request holds three messages: the original prompt, an assistant message with everything accumulated, and a user message asking Claude to go on. This Python SDK function repeats until the stop reason changes or three attempts are used:

```python
def get_complete_response(client, prompt, max_attempts=3):
    messages = [{"role": "user", "content": prompt}]
    full_response = ""

    for _ in range(max_attempts):
        response = client.messages.create(
            model="claude-opus-5-6", messages=messages, max_tokens=4096
        )
        full_response += next(
            (block.text for block in response.content if block.type == "text"), ""
        )
        if response.stop_reason != "max_tokens":
            break
        messages = [
            {"role": "user", "content": prompt},
            {"role": "assistant", "content": full_response},
            {"role": "user", "content": "Please continue from where you left off."},
        ]

    return full_response
```

*Symptom 2: the stitched-together result has gaps.*

Check whether the request enables Resumable Messages, a beta feature that lets one turn span several requests. With it on, `content` omits the incomplete block, so code like the function above can drop text. Use the Resumable Messages steps for resuming a turn in place of this pattern.

*Symptom 3: a much larger `max_tokens` is wanted in one call.*

Above roughly 21k, the Python SDK requires streaming. Either stream the request or keep the non-streaming value lower, such as `max_tokens=20000`.